# Worked example: recording a tutorial with Claude Code 2.1.0

A developer plans to record a Japanese-language screencast of Claude Code, Anthropic's terminal coding tool, using features added in version 2.1.0.

She begins with the display. Setting the `IS_DEMO` environment variable hides her email and organization from the UI, an option meant for streaming or recording. For the response language she uses the `language` setting:

```
language: "japanese"
```

The demo project needs its own file picker behavior, so she sets `respectGitignore` in `settings.json`, which controls the @-mention picker per project. She also sets `CLAUDE_CODE_FILE_READ_MAX_OUTPUT_TOKENS` to override the default file read token limit.

Next come the Bash tool permissions. Because 2.1.0 accepts `*` at any position in a rule, she writes `Bash(npm *)` for npm commands and `Bash(git * main)` with the wildcard in the middle. A leading wildcard, as in `Bash(* install)`, is valid too.

She records in Ghostty, one of four terminals, along with iTerm2, WezTerm and Kitty, where Shift+Enter works without changes to the terminal config. While editing prompts she shows the new Vim motions: `yy` to yank, `p` to paste, `>>` to indent, `J` to join lines, `;` to repeat an f/F/t/T motion, and the `iw` text object.

To open the task she types `/plan`, which enables plan mode straight from the prompt. Her last segment covers remote sessions, where she notes that `/teleport` and `/remote-env` are for claude.ai subscribers who want to resume and configure those sessions.